A wealth management advisor has ten minutes before a team meeting and no time to comb through a spreadsheet, yet he needs to know which companies in a peer set look expensive and why those peers were picked.

The `/comps` command in Anthropic's anthropics/financial-services repository delivers two things. The first is the comparable company analysis itself, as an Excel file (.xlsx). The second is a summary that highlights the rationale for the peer group selection, key insights on which companies trade at a premium or a discount, and the median multiples for reference. The advisor can read the summary first and open the workbook for detail. The repository describes such outputs as drafts for review by a qualified professional, not investment recommendations.